Legacy Zero Data Retention (ZDR) workspaces get an exception during the move to customer-owned storage under Enterprise Frontier Safeguards (EFS, beta). Ordinarily, a workspace's Sealed Safety Data might go to Anthropic-managed storage until the move to your bucket takes effect. On Claude Platform, when an existing Legacy ZDR workspace gets its first bucket, Anthropic retains no more of that workspace's data than on Legacy ZDR until the change takes effect.